**Retirement of an MCP working group through completion or inactivity**

Retirement ends a working group, the kind of Model Context Protocol (MCP) group that builds a concrete solution. Besides the route in which a Lead or Core Maintainer proposes it and a Core Maintainer or Lead Maintainer approves, two conditions also lead to it. A working group is retired when it has completed all planned deliverables, or when it has had no active work for a sustained period.